Every manifest for a bike-share maintenance planner lives in Git, and Argo CD applies it automatically. Noor is scheduling the afternoon when she adds an outbound proxy for the agents, and wonders what to do first.

She should turn off automated sync. Installing the egress gateway for self-hosted Claude Managed Agents on Kubernetes involves manual changes and stopping the dispatcher, and a tool such as Argo CD can undo those changes and restart what she stops. Sync stays off until everything runs again and the configuration that Argo CD syncs from matches what she deployed.

Her first install step builds and pushes the gateway's image from the top directory of the installed release's archive, using the `PLATFORM`, `REGISTRY`, and `TAG` variables from her Kubernetes deployment:

```bash
docker buildx build --platform "$PLATFORM" -f kubernetes/egress/Dockerfile -t "$REGISTRY/cma-egress:$TAG" --push .
```